**How to check a Claude Platform OAuth app before inviting people to link**

Linked billing lets a customer link their Claude organization to one of your app's user profiles. These checks remove common causes of `access_denied` before the first person tries.

1. **Account for beta status.** The feature is in beta on the Claude API. Send the header `user-profiles-billing-2026-10-01` on requests that include `billing_policy`; other requests don't need it. Expect that endpoints, parameters and behavior may change, and note that it might not be suitable for production use.

2. **Open linking up.** Look at **Who can link**. When it reads "only" after your organization's name, no one can link the app. Choose **Any Claude user** on the **Settings** tab, then click **Save changes**.

3. **List your testers.** Until the app is live, people absent from the **Test users** list can't link. Either add each tester or publish the app.

4. **Make sure the approver has an organization to select.** If the approval page has none to offer and the person clicks the button back to your app, you receive `access_denied`. The page comes up empty when:
   - the person holds neither the Admin nor the Billing role in any Claude organization;
   - the app is live and the person's sole organization is the one that owns the app;
   - all of the person's organizations are of a kind that can't link;
   - the user profile you sent is linked to an organization the person can't approve for, a case that might produce `user_profile_already_linked` instead.

The second item matters after publishing: a teammate whose only organization is yours can't link the live app.